Candid connector searches in Claude work best when the location is specific. Good examples are "nonprofits in Brooklyn, New York" and "foundations serving rural Montana communities." By contrast, "organizations in the Northeast" is too broad. The Candid connector gives Claude access to Candid's data on nonprofits and foundations, is currently in beta, and is available to all paid Claude plan users.